What Claude can view in a fleet's Samsara data is limited to what the signed-in person is already able to view in the Samsara dashboard. The limit exists because access is governed by that person's role-based permissions in Samsara, and sign-in happens through OAuth with their own Samsara account. These access terms are the ones listed for the Samsara MCP plugin in the Claude marketplace.